**Q: I'm building a slide that puts Anthropic's physics scores for Claude Opus 5.5 next to CritPt numbers from papers. Fair comparison?**

No, the two sets of scores can't be compared. Anthropic's physics set is internal: 70 research-level problems adapted from the public CritPt benchmark (Zhu et al., arXiv:2509.26574, 2025), with problem statements that expert reviewers corrected.

Grading is also specific to the set. Claude Opus 4.6 scores each answer with partial credit, using the set's grading prompt, against expert reference solutions that aren't public. The reported score is the mean grade over a problem's attempts, averaged across problems, in points out of 100. Anthropic used it on September 24, 2026 to compare Claude Opus 5.5 configurations with one another.